Priya, an identity engineer at a logistics firm, was asked to prepare forty developer accounts before the company's Claude apps gateway went live. She looked for a place to upload a user list, then for a SCIM endpoint (the usual way to sync accounts into an application), and found neither.

Nothing was missing. The Claude apps gateway keeps no user directory of its own. It authorizes each request from the token that the company's identity provider (IdP) issued to the user, reads group membership from that token's `groups` claim, and evaluates the policies in the `managed` block of `gateway.yaml` against it. There is no roster to enumerate and no account to pre-create. A SCIM endpoint would have nothing to sync into, so the gateway has none.

Priya's work belongs in the IdP: create the users there and place them in the groups that the gateway's policies match.